"Anthropic-operated tunnel edge" is an alias for the tunnel edge in MCP tunnels on Claude Platform (research preview), and it reflects only half of a split. The edge servers are Cloudflare's, and Cloudflare operates the underlying network. The tunnel running over those servers is provisioned and controlled by Anthropic. The tunnel edge is also what cloudflared, the connector inside your network, dials out to.